**Q: I assumed Managed Agents transcripts vanish once the agent finishes, like zero data retention. Right?**

No. Claude Managed Agents, currently in beta under the `managed-agents-2026-04-01` header, is not eligible for zero data retention (ZDR). One exception exists: self-hosted Managed Agents under Legacy ZDR.

A session is a stateful resource, and its transcript stays stored until you delete it. The agent finishing its task does not clear that record. If you want a transcript gone, use the delete operation on the session. Archiving is a separate operation from deleting, and deletion is the one that ends the transcript's persistence.